Auction bidders want lot descriptions answered while the clock is running, so an online auction house's developer adds a go-faster option to requests for Claude Sonnet 5.6. Calls that worked a minute earlier now come back as a 400.

The option is `speed: "fast"`, and its support depends on the platform. Claude Sonnet 5.6 and Claude Opus 5.6 return a 400 for it unless the Fast Mode page lists it for the platform in use. The developer should look up that page for the platform the auction house calls. If it is listed there, this field can stay in the request body:

```json
{"speed": "fast"}
```

Otherwise the field has to be removed. A 400 `invalid_request_error` is not retryable on the Claude API, so resending the unchanged request does not help.